**Why SQL that runs is not proof of a good result**

When Claude generates SQL from a plain-language question, a clean execution settles little. Correctly written SQL can produce an answer that is wrong, and SQL that does the job can still be a poorer route to the result than an alternative. The requests themselves range from easy lookups to very complex queries. These three complications are why "Text to SQL with Claude," published in the Claude Cookbook on September 23, 2024, warns that evaluating a Text to SQL system is not always a simple matter.